`instructions` in the JSON body of an Update Bundle request sets a Claude Tag Bundle's instructions, and C# and Go name the field `Instructions`. Text replaces whatever was stored and isn't trimmed. When the field is omitted, the stored instructions stay as they are. A change doesn't affect sessions that are already running, which keep the instructions that they started with. Update Bundle is part of the Claude Tag API, in beta for Claude Enterprise organizations only.

```json
{"instructions": "Answer in short paragraphs."}
```